Before declaring an agent and a memory store for a print shop's order-status helper, a freelancer wants the complete list of sign-ins that Terraform will accept for them.

Claude Managed Agents resources in the beta Anthropic Terraform provider (`anthropics/anthropic`), such as `anthropic_beta_agent` and `anthropic_beta_memory_store`, need a credential that acts in one workspace. On the Claude API, four qualify:

- a plain `ant auth login`
- a Workload Identity Federation profile with the `workspace:developer` scope
- an API key scoped to a workspace
- an unscoped API key (not an Admin API key) with `workspace_id` set in the provider block, from provider 0.2.0

The login suits work at a terminal and the federation profile suits a pipeline. Either API key is for when neither works. Working from a laptop, the freelancer runs `ant auth login`.